**I've always installed Mac apps by dragging them out of a DMG, so I was going to use that for our company-wide Claude Desktop rollout. Is that the one to pick?**

Pick the `.pkg` instead. Claude Desktop for macOS is offered both as a `.dmg` for drag-and-drop installation and as a `.pkg`, the standard macOS installer package, and the `.pkg` is the one recommended for enterprise deployment.

It also matches the central deployment procedure available to administrators on Team or Enterprise plans. In that procedure you upload the PKG to your mobile device management (MDM) solution, such as Jamf, Kandji or Microsoft Intune, and deploy it from there to the target machines.